An empty or undersized page does not mark the end of the results from List Code Artifacts (`GET /v1/compliance/apps/code/artifacts`) in the Claude Compliance API. A loop that stops at the first such page can quit early. Likewise, `has_more: true` only means a token is set; the page it leads to may hold nothing. The stopping condition is the absence of `next_page`. Until then, pass its value unchanged as `page`, treating it as an opaque string whose format may change without notice.